A build engineer chains agent steps in a script, where a later step depends on a document that an earlier one was told to save. He wants the run to stop with a clear message if that file is absent. The Claude Cookbook vulnerability detection agent (April 22, 2026, Python Claude Agent SDK, `claude-opus-4-7`) checks the disk in plain Python after its interview turn, the turn that is instructed to write the refined threat model:

```python
tm_path = TARGET_DIR / "THREAT_MODEL.md"
if not tm_path.exists():
    raise RuntimeError("interview agent did not write THREAT_MODEL.md; check the trace above")
threat_model = tm_path.read_text()
```

`TARGET_DIR` is a `pathlib.Path` to the agent's working directory. A missing file raises `RuntimeError`; otherwise `read_text()` loads it. Before the session, the recipe also runs `(TARGET_DIR / "THREAT_MODEL.md").unlink(missing_ok=True)`, which removes any copy left from an earlier run.